**Our team keeps going back and forth on whether a new Claude feature should be a fixed sequence of calls or something more open-ended. Is there a quick test we can apply?**

Try to picture the flow of steps before anything runs. If you can, build a workflow, which is a predefined series of calls to Claude aimed at a known problem.

For example, if everyone on the team agrees that the feature reads a product description, then summarizes it, then translates the summary, you have already pictured the flow, and a workflow fits. When the exact path to a solution can't be determined ahead of time, you are in the territory of agents, where Claude gets a set of basic tools and forms its own plan for using them.